How does an engineer conclude that individual contributor (IC) work, as opposed to managing people, suits the current stage of a career, and what is left to learn about leading from that seat while AI agents fundamentally change how software gets built? Grab's Ryan Law is to address both questions from his own experience, covering his decision and the lessons he is still working through. His session, on Anthropic's claude.com webinar calendar for December 17, 2026, is titled "Back to Individual Contributor (IC)".